**The `theme` field in `differentiation.json`**

`theme` is a top-level field of `differentiation.json`, the file that the `k12-lesson-differentiation` skill (anthropics/k12-teacher-skills) writes to describe a teacher plan and three tier worksheets. Its schema skeleton is:

```
theme: {primary: "#…"}
```

On the Word path, where the file is rendered into Word documents, this top-level `theme` applies to all four documents. Per-document `theme` overrides remain available.